# Claude Code 2.1.269 for platform operators: telemetry, gateways, workflows and MCP

Claude Code 2.1.269, released on September 11, 2026, added three environment variables and one MCP improvement that matter to people who run Claude Code for a team.

**Repository-aware telemetry.** `OTEL_METRICS_INCLUDE_REPOSITORY` was added to tag OpenTelemetry metrics and events with `vcs.*` repository attributes. Commit events were a special case: they got `vcs.ref.head.*` attributes with a second variable, `OTEL_LOG_TOOL_DETAILS`.

**Slow gateways.** When Claude Code works through an LLM gateway, it discovers models at the gateway's `/v1/models` endpoint. That discovery step had a default timeout of 3 seconds, and the release added `CLAUDE_CODE_GATEWAY_MODEL_DISCOVERY_TIMEOUT_MS` to extend it.

**Wide fan-outs.** The Workflow tool limits how many agents run at the same time within one run. `CLAUDE_CODE_WORKFLOW_MAX_CONCURRENT_AGENTS` was added to raise that limit, with a range of 1–256. It was intended for inference-bound fan-outs, meaning runs in which many parallel agents are limited by model inference.

| Variable | What it governs | Number to remember |
|---|---|---|
| `OTEL_METRICS_INCLUDE_REPOSITORY` | `vcs.*` tags on metrics and events | none |
| `CLAUDE_CODE_GATEWAY_MODEL_DISCOVERY_TIMEOUT_MS` | `/v1/models` discovery timeout | default 3s |
| `CLAUDE_CODE_WORKFLOW_MAX_CONCURRENT_AGENTS` | concurrent agents per Workflow run | 1–256 |

**Late MCP servers.** The fourth change concerned Model Context Protocol (MCP) servers marked `alwaysLoad`. In first-party sessions with telemetry disabled, such a server that finished connecting in the middle of a conversation became usable on the next turn, with no tool-search round trip. Version 2.1.271 (September 14, 2026) brought the same improvement to Foundry and Claude Platform on AWS sessions.

Run `claude --version` to check which version is installed.